An auditor new to the `ant` CLI's code marks four alarming spots in its sign-in handling: a command that prints a secret, an option read directly on one command, raw HTTP calls for tokens, and a function that quits the program outright.

The repository-specific "Don't report these" list in `REVIEW.md` of anthropics/anthropic-cli covers each one. Reviewers leave alone:

- a credential value printed by `ant auth print-credentials`;
- a flag read on the command that declares it, such as `--workspace-id` on `ant auth login`;
- `net/http` requests to the OAuth token endpoint made through `config.NewTokenHTTPClient()`;
- `os.Exit` after a failed credential step in `getDefaultRequestOptions`, whose signature has no error to return.

After confirming that each spot matches these descriptions exactly, the auditor removes all four from the review.